**Tinysend's developer tier**

The Tinysend plugin, which is for writing, sending and following tinysend newsletters, carries the Verified developer tier on the Claude marketplace. The marketplace explains the label this way: "Verified plugins come from developers whose identity Anthropic has verified." The tier is a statement about the developer's identity, and Tinysend's listed maker is system operator.